**Q: I was planning to give our analysts' directory group its own Organization instructions in Claude for Government, since groups can override anything. How do I set that up?**

You can't, because not every Config setting is available for groups. Four settings can be set at the tenant and organization levels but not at either group level (tenant-wide group or organization group):

- **Organization instructions**
- **Organization Analytics connector**
- **Analytics API**
- **Tenant usage keys**

Settings that only a tenant administrator can set also can't be set for a group. For Organization instructions, set the value on the tenant's or the organization's Config page, found at **Settings > Config** in the admin portal.